Free Cash Flow (FCF) has its own line in the cash flow statement template of the initiating-coverage skill in Anthropic's financial-services repository. The line, with an FCF margin % row under it, is placed directly after Cash from Investing and before financing activities. The investing activities above it consist of three rows: capital expenditures, acquisitions and other investing. The template belongs to Step 5 of Task 2, Financial Modeling.